"Reliable knowledge cutoff" is a specification of Claude models that gives the date through which a model's knowledge is most extensive and reliable. For Claude Opus 5.6 (`claude-opus-5-6`), it is October 2026. The training data cutoff is a separately stated value, and on Claude Opus 5.6 it falls in the same month, October 2026. Both dates come before the model's release on December 21, 2026.